Pre-rollback contents are what an intact session finds in `/workspace` after a Docker Compose deployment of self-hosted Claude Managed Agents leaves release 0.16.x or earlier. Intact here means that the session wasn't archived, wasn't deleted, and wasn't lost when a backup was restored; volumes of sessions in those three groups are deleted instead. Files made during the time on the old release lasted only until their sandbox stopped. The step that returns the earlier files is upgrading again.